Parallel Search, a plugin in the Claude marketplace, is described in its listing as useful for four kinds of work. The listing says it can fact-check claims, find sources and extract quotes from API docs. It also says users can get deep research reports, and that these reports come with citations to original sources.